"Invalid signature" is an error that `join()` can throw in the Zoom Video SDK for web. The Zoom plugin's troubleshooting guide lists four causes: an expired JWT (seen in its `exp` claim), a malformed JWT, a wrong SDK key or secret, and a topic that does not match the JWT's `tpc` claim. Its fix is to generate the JWT on the server side, check the expiration (typically 24 hours), verify that the topic matches `tpc`, and verify the SDK key.